A backend developer at a travel startup moved one service to Claude Sonnet 5.5 and wants to see that model's token consumption alone. So far she has downloaded the whole organization's usage and deleted the other models' rows by hand.

The Messages Usage API in Anthropic's Admin API does that filtering on the server. Its endpoint is `usage_report/messages` under `https://api.anthropic.com/v1/organizations`, and the array query parameter `models[]` restricts the report to the model IDs listed. The call needs an Admin API key from the Claude Console, which starts with `sk-ant-admin`. In Python with `requests`:

```python
import os
import requests

response = requests.get(
    "https://api.anthropic.com/v1/organizations/usage_report/messages",
    headers={
        "anthropic-version": "2023-06-01",
        "x-api-key": os.getenv("ANTHROPIC_ADMIN_API_KEY"),
    },
    params={
        "starting_at": "2025-06-01T00:00:00Z",
        "ending_at": "2025-06-08T00:00:00Z",
        "bucket_width": "1d",
        "models[]": ["claude-sonnet-5-5"],
    },
    timeout=30,
)
```

The square brackets are part of the parameter name, and the value is a list.